"Which name and which owner do I give the scratch database?" asks a platform engineer at a concert-venue booking service. He wants somewhere harmless to try a backup of self-hosted Claude Managed Agents on Kubernetes, and he was about to guess.

Both answers are in the server values file. The connection string in `migrate.database.url` names the database (`<database>`) and the role (`<role>`). When `migrate.database.url` isn't set, read them from `database.url` instead.

Then a database administrator connects to the `postgres` database and creates the second database, with `_restored` appended to the name and the same role as owner:

```sql
CREATE DATABASE <database>_restored OWNER <role>;
```

The backup is loaded there while the deployment keeps running, and the database is dropped when the test ends. Don't start a server on it, because the backup's unfinished turns would run again.